`DIR/round{r-1}_q{k}.partial.md` is the file that the math-proof plugin's siege skill has for a previous-round query whose status is "partial" (`DIR` is the run directory, r the current round, k the query number). It holds the notes of a reasoning engine that was cut off part-way. The plan brief has the judge read it for leads and for material to build new queries on, but nothing in it is established. It can prompt an OPEN line in the claims ledger or a query, never by itself a PROVED line, except when it holds a complete written proof or refutation of the goal.